**Lecture notes: the network boundary in Claude Managed Agents**

In Claude Managed Agents (beta), an agent's code runs in a sandbox, an isolated workspace for commands and files. Where the sandbox sits determines who draws its network boundary and what crosses it.

**1. Cloud environment.** Anthropic starts a fresh Linux container per session on infrastructure it manages, isolated and stocked with common languages, databases and utilities. Your controls live on the environment: the network rules that set its reach, and the extra packages to install. The sandbox's files and state reach Anthropic.

**2. Self-hosted sandbox.** A worker, which is a program you run, executes the bash and file tools on your machines. Reach follows your own network policy, and you maintain the network limits on the worker hosts.

**3. What stays inside.** With a self-hosted sandbox, files and processes remain on the worker, which is why it fits data that can't leave a network.

**4. What goes out.** Whatever a tool returns to the model travels to the Managed Agents service, even when the file it came from stays put.

**5. Internal services.** Bash, file tools and custom tools served by the worker operate inside your network, so they can reach hosts with no public route. MCP servers follow another path, because Anthropic makes that connection and the worker does not. A private server in front of a ticket system or company wiki can be reached through an MCP tunnel, whichever environment type you use. Tunnels are a research preview behind an access request, and they are available on the Claude API, not on Claude Platform on AWS or Claude Models on Google Cloud (Anthropic managed).